**An exception or an empty value, and two ways to cope**

A Python program using Claude structured outputs may hit `pydantic.ValidationError` or find `parsed_output` set to `None`, while a TypeScript program sees `AnthropicError` or `null`. The exception comes from JSON that was cut short and says nothing of the stop reason. The empty value means no `text` block arrived in `content`. One remedy is to switch to `client.messages.create()` and inspect the stop reason ahead of parsing. The other is to catch the exception and look at the stop reason before touching `parsed_output`. Both symptoms come from `client.messages.parse()` at `schema_enforcement_failed`, on models later than Claude 5.5.